**Q: New to this. If we use Claude apps gateway with Amazon Bedrock, does each developer still need AWS credentials on their laptop?**

They don't. With Claude apps gateway, the upstream credential, whether it is a cloud credential or an API key, stays in your organization's infrastructure, where the gateway holds it. Developers using Claude Code sign in through your corporate identity provider with single sign-on (SSO). In return they receive short-lived bearer tokens, which Claude Code presents to the gateway. The arrangement is the same for other upstreams, such as Microsoft Foundry or the Anthropic API: developers carry only their gateway token, never the provider's key.